An IT administrator at a pharmaceutical company is asked to set up a life sciences data plugin for a research team. He has two questions: whether it can change any records, and whether the researchers need new credentials.

The Claude marketplace listing for Maven Bio answers both. It states that the Maven Bio MCP server authenticates every call and enforces read-only access and response limits. Read-only access means that data can be retrieved through the server but cannot be altered through it. On credentials, the listing says that users sign in with OAuth 2.1 against their existing Maven Bio identity. Each researcher therefore uses a Maven Bio identity that they already hold. These are the statements of the Maven Bio listing about how its server works.